**`unknown` after a completed content scan**

`unknown` can appear in the Plugins API as the result of a plugin version's content scan that is `completed`. Like every result other than `pass` or `warn`, it should be handled as a block unless you know content scanning is off. The first response is to store a new version. Should that version come back `unknown` as well, and you see nothing in the files to change, contact support.